An advisor should not be walked through a position table and flags that they can read in the file. After writing an alternative-investments brief, Claude therefore begins its chat message with the brief's own Executive Summary, sentence for sentence, and moves straight to a compact close. That close offers two to four directions to go deeper, asks whether a .docx or .pdf is wanted, and repeats the open questions listed under "For the advisor". The /alts-brief skill in Anthropic's Claude for Financial Advisors plugin calls this the Summary-First Convention.